**Q: The call prep drafts from Claude Cowork are fine but don't look like our team's sheets, and I never know which parts to double-check. Tips?**

There is a fix for each problem. For the format, drop a prep sheet you like into the working folder, the folder Claude reads from, and Claude matches its structure and voice. For the review, add this line to your prompt:

```
flag anything you're not confident about
```

Claude then marks the points it is unsure of, which tells you where to look first when you go through the draft. The two techniques can be used in the same request.